A `page` cursor from the local session messages endpoint of the Claude Platform Compliance API (`GET /v1/compliance/apps/sessions/local/{session_id}/messages`) is bound to two things: the session it was issued for and the `order`, meaning the sort order. Presenting it for another session or another sort order returns a 400 `invalid_request_error` that reads `The page parameter is not a valid cursor for this request.` Keep the session and `order` the same for as long as the cursor is in use.